**Q: Am I right that skill-creator's Post-hoc Analyzer looks at the comparator's verdict before it opens either skill?**

Yes, that is the order. The Post-hoc Analyzer is the agent in Anthropic's skill-creator plugin (`anthropics/claude-plugins-official`) that explains why one skill won a blind comparison. Its first step is to read the output of the blind comparator, the agent that picked the winner, from the JSON file at `comparison_result_path`.

From that file the analyzer notes the winning side (A or B), the comparator's reasoning and any scores. It then works out what the comparator valued in the winning output. Reading the two skills comes afterward, as step 2, and reading the two execution transcripts is step 3.